`/code-review` is the code review command in Claude Code, Anthropic's agentic coding tool. Version 2.1.288 added the option `--max-findings <n>|all`, which reports more or fewer findings than the usual limit. The choice is reused until `--max-findings default` is passed. Version 2.1.290 changed the command at medium effort: on models without tuned review settings, including Opus 5.5 and Sonnet 5.5, it also reports cleanup findings and CLAUDE.md conventions findings.

```
/code-review --max-findings all
/code-review --max-findings default
```